**Code review: a Claude prompt change submitted without a score**

*Proposed change (Python prompt template):*

```python
# v1
prompt = f"""
Please answer the user's question:

{question}
"""

# v2
prompt = f"""
Please answer the user's question:

{question}

Answer the question with ample detail
"""
```

**Author:** I added a more specific instruction at the end. It reads better to me, so I would like to replace v1.

**Reviewer:** The wording seems reasonable, but neither of us knows whether it works better until it is measured. A prompt evaluation, or eval, exists to take the guesswork out of this decision. Please treat v1 as the baseline: it is the initial draft against which improvements are tested.

**Author:** What do you need to see?

**Reviewer:** First a baseline score. Run v1 over the evaluation dataset of sample questions, send each complete prompt to Claude, have the grader score the responses and average the results. With that number established, switch to v2 and run the entire process again. Comparing the two averages shows which version performs better.

**Author:** Is there a precedent for this edit helping?

**Reviewer:** The Claude Academy course "Claude with Google Cloud's Vertex AI" uses exactly this pair of prompts as its example. There v1 scored 7.66 and v2 scored 8.7, which is objective evidence that "Answer the question with ample detail" improved the prompt in that example. Post your own two scores here.

**Author:** And if v2 comes out ahead?

**Reviewer:** We can adopt it as the better-performing version, or you can keep iterating to reach a higher score.